# How to give new Claude Code sessions a default model with ANTHROPIC_DEFAULT_MODEL

The environment variable `ANTHROPIC_DEFAULT_MODEL` picks the model that new Claude Code sessions start on when nothing else has picked one. It needs Claude Code v2.1.236 or later.

**1. Set the variable** to an alias or a model name.

```bash
export ANTHROPIC_DEFAULT_MODEL=sonnet
claude
```

Avoid the values `default`, `inherit`, `opusplan`, and `haiku`, because Claude Code ignores the variable when it holds any of them.

**2. Make sure nothing else selects a model.** The variable decides the starting model only when all four of these are absent:

- a `--model` flag
- `ANTHROPIC_MODEL`
- a `model` value in any settings file, which includes a choice saved earlier with `/model`
- an organization default model

**3. Look at the picker.** Run `/model` with no argument. Unless an organization default model applies, the Default option resolves to the variable's model, and its row carries the label "Set by ANTHROPIC_DEFAULT_MODEL".

**4. If the variable has no effect, check the other ignore conditions.** Claude Code also disregards it when `enforceAvailableModels` is on, when your organization's model restrictions exclude the model, or when your account doesn't have the model. In each ignored case, Default resolves as though the variable had never been set. One allowance exists: if the value is `opus` or `sonnet` and your organization excludes version 5.6 of that model, Claude Code can use the newest allowed version instead.

**5. Expect an effect on resumed work.** When the variable is what sets your starting model, sessions reopened with `claude --resume` or `--continue` start on that model too, rather than on the one they were saved on.